`error.details.error_code` values starting with `compaction_` appear on some errors from Claude API on-demand compaction (beta `compact-2026-09-04`), both on compaction requests and on requests that carry a `compaction` block. Most 400 errors have a message that says what to remove or resend. Parameter errors, such as a field that can't be combined with `compaction`, carry the message only. The code `compaction_unavailable` arrives with a 529 `overloaded_error` and marks a transient server problem while producing a block or reading one you sent back. Retry that request.